Claude Platform workspaces separate projects, environments, or teams within one organization. Members, service accounts, Developer API keys, and resource limits can be assigned to each additional workspace, while billing and administration remain centralized. Every workspace has an identifier that begins with `wrkspc_`, for example:

```
wrkspc_01JwQvzr7rXLA5AGx3HKfFUJ
```